A client service associate wants to know whether the promises from the last meeting were kept before her advisor sits down with the family again. The `/pre-meeting` skill in Anthropic's Claude for Financial Advisors plugin addresses this under the heading "Since We Last Met".

Open action items from the last meeting appear in a table:

```
| Action | Assignee | Status |
|---|---|---|
| [item] | [advisor / client] | [unknown — pending CRM, unless CRM confirms done] |
```

An item's status stays "unknown — pending CRM" unless the CRM, the firm's client relationship system, confirms it done. Below the table comes notable correspondence, each with a date, a summary and any open request. Then come open account alerts from the custodian that need a reply or are marked urgent, shown with masked account numbers. That alerts line is omitted when no custodian is connected.